A workspace ARN (the identifier AWS IAM uses for a workspace resource) on Claude Platform on AWS has this form:

```text
arn:aws:aws-external-anthropic:{region}:{account-id}:workspace/{workspace-id}
```

`{region}` is always filled in, and it equals the region to which the workspace is bound. `{workspace-id}` is the tagged workspace ID, which starts with `wrkspc_` and is identical to the value passed in the `anthropic-workspace-id` header.